**Agent's deployed. How do I start a session with the commerce-agents shopping agent?**

Two things must exist first: an environment, and a vault holding the credential for your storefront MCP server. On Managed Agents (beta), the platform matches the vault entry to the server in the shopping agent's manifest by URL. With both in place, post the three ids to the sessions endpoint:

```bash
H=(-H "content-type: application/json" -H "x-api-key: $ANTHROPIC_API_KEY"
   -H "anthropic-version: 2023-06-01" -H "anthropic-beta: managed-agents-2026-04-01")
curl -sS https://api.anthropic.com/v1/sessions "${H[@]}" -d '{"agent": "<AGENT_ID>",
  "environment_id": "<ENVIRONMENT_ID>", "vault_ids": ["<VAULT_ID>"]}'
```

The agent id is the one that the live deploy in Anthropic's commerce-agents repository prints. After the session is created, your app posts `user.message` events to it and reads its event stream.